**Q: Reviewers can read a diff. Why would the `/claude-api hillclimb` write-up need to justify each edit as well?**

A diff shows what changed but not why it helps, and the final report is what lets someone trust that diff enough to merge it. A hill-climb improves a Claude-powered app over several eval rounds, and each round's change is recorded in a `change.md` file. In the report, every change that is applied to the codebase right now appears with its one-sentence "why" taken from `change.md`.

That sentence has to be specific. "Reworded the system prompt" falls short: it names an action and leaves the reviewer with no explanation of how the new wording improves the app's results.